**`availableReportTypes` in TRES Finance's GraphQL API**

`availableReportTypes` is the TRES Finance GraphQL query that lists the report types available to an organization:

```graphql
query { availableReportTypes { name exportType entitiesType llmDescription } }
```

The tres-report-create skill in the TRES Finance plugin for Claude Code treats this query as authoritative, because the org catalog evolves. When a requested report does not appear in the skill's own table, Claude is instructed to derive it from the schema rather than guess.